"Covered Models under Anthropic's BAA" is a Claude Help Center article (https://support.claude.com/en/articles/15455031) for organizations that use Anthropic's HIPAA-ready services under a Business Associate Agreement (BAA). It states which configurations can access Covered Models as Eligible Services. Covered Models are the Claude models Anthropic has designated for additional safeguards, including Claude Fable 5.2, Claude Fable 5.1, and Claude Fable 5.